A bulk job that calls Set Up Slack Channel across many Slack IDs may get `400` for one conversation and find no way to set it up through that request. In the beta Claude Tag API, which is restricted to Claude Enterprise organizations, that is how group direct messages behave. The request fails when one isn't set up yet and also whenever settings are included. A `200` comes back, as for a read, only with no settings object and a group direct message that's already set up.